**Q: I assumed that Claude in a Slack channel could only handle quick one-line questions. For anything pulling from several places, I'd still need to gather the material myself, right?**

No. Claude Tag, which puts Claude in a channel of a team workspace like Slack on Team and Enterprise accounts, accepts complex, multi-source tasks directly from the channel. A single request can cover several sources, like this one:

"Compile a list of outstanding action items for this week. Check the threads from the last three days in this channel, our meeting notes in Google Drive, and our open Asana tasks."

That one message points Claude at channel threads, Google Drive notes and Asana tasks together. Claude sifts through whatever you have given it access to and compiles the information for you.